After months of tuning Claude Code, Noor has a setup her fellow data analysts keep asking for. Each time, she zips up several pieces, emails them and writes a paragraph explaining what goes where.

Plugins replace the zip file. In Claude Code, a plugin bundles and shares a feature set: it packages extension features, the layer that includes skills (reusable knowledge and workflows), subagents, hooks and MCP connections, so they can be distributed together.

Some capabilities arrive this way too. Code intelligence, which connects Claude to a language server for symbol-level navigation and live type errors, relies on an LSP tool that stays inactive until a code intelligence plugin for the language is installed. Noor will find setup instructions, examples and configuration options in the plugins guide. If she ends up with several plugins, a marketplace can host and distribute the collection.